**One `budget` shape for sessions and deployments**

The `budget` object in Claude Managed Agents (beta) has a `type` of `"limit"` and a `max_list_cost` containing `amount` (cents, as a string) and `currency` (`USD`). Sessions and deployments use it in identical form:

```json
{
  "budget": {
    "type": "limit",
    "max_list_cost": { "amount": "2000", "currency": "USD" }
  }
}
```

A deployment takes this object when it is created and when it is updated. An updated value reaches sessions the deployment starts from then on; sessions already running are unaffected.